**Q: Someone told me to run `/claude-api preserved-thinking-migration` whenever caching misbehaves. Our agent only appends new messages, and `system` and `tools` never change. Still necessary?**

Not on that description. The `/claude-api preserved-thinking-migration` subcommand is the follow-up for Claude API code that edits, trims or reorders earlier messages, `system` or `tools` between calls. When nothing in the loop changes earlier turns, it isn't called for.

Verify the claim by reading the loop, though, and look for any step that touches previous content between one call and the next. Should you find one, say a helper that rewrites an old message, note where it is, and the migration becomes the right next step. If the loop really is append-only, turn to the other check for a caching problem: whether a cache breakpoint is set.